The report contract in `/claude-api build-eval` is a single output shape: `results.jsonl` together with `traces/`. The eval report for a Claude-powered app needs nothing else from the code that ran the cases. Because of this, an existing harness (the script that runs the app over its inputs) stays in place and gains a thin adapter that emits output in that shape, and the workflow's own scaffold does not replace it.